A help desk technician gets a ticket: an employee can't send screenshots to Claude from the text box that pops up over other apps on her Mac. That box is quick entry in Claude Desktop, and it depends on three macOS permissions, so they are a sensible thing to check.

- **Screen recording** is required to capture screenshots and share application windows.
- **Accessibility** is required for quick entry functionality.
- **Speech recognition** is required for voice dictation, which works on macOS 14 or later only.

He opens System Settings > Privacy & Security, where all three can be reviewed or changed. For this ticket, Screen recording is the relevant one. He also confirms that the Mac runs macOS 12 or later and that Claude Desktop is running, which may be in the background.